Before touching any configuration, a waste collection company's network admin asks what he must open up for a new depot machine that will help carry Claude's calls to the route-planning tools. The developer had assumed that the network work done for the original machine covered it.

That work doesn't carry over. Each cluster or host added to an existing Claude Enterprise MCP tunnel has to meet the prerequisites first, and those include an IP allowlist entry and outbound connections for the new cluster or host itself.

Which set applies depends on how the tunnel stack is deployed. A new cluster meets the Helm prerequisites, and a new host, such as this depot machine, meets the Docker Compose prerequisites. After that the developer can prepare the deployment directory, remembering that the host runs one tunnel client out of the three allowed across all installs.